Standalone Claude Design, at claude.ai/design, starts design system setup from an organization. Click the current organization name in the lower left corner of the project picker, then select your organization or create a new one. Claude Design redirects you to an onboarding flow, which you complete. The assets that define your brand and product can be uploaded during that onboarding, or afterward from the organization settings.